# A conversation about tying Claude activity to people

Two engineers on a security team at a Claude Enterprise organization were comparing Claude Compliance API integrations, the partner products that bring Claude activity into existing security tools.

"I want each event tied to a person," the first said.

"Kapalins attributes every event to a user," the second replied. "It also puts Claude Enterprise activity on the same timeline as every other AI tool we use, and evaluates it all with one policy engine and one set of detection rules. When it raises an incident, an evidence chain backs it."

"What if I care about groups more than individuals?"

"Then Harmonic Security fits. It breaks AI usage and adoption insights down by team, department and location. Its proprietary detection models classify every interaction on Desktop, Web, Mobile, Claude Code and Cowork, and it surfaces prompt injection and sensitive-data exposure too."

The first engineer asked about tools. "Can we tell which MCP servers someone invoked?"

"Lasso Security shows which Model Context Protocol servers and skills get invoked, along with who is using Claude and what they are doing. We would define the policies, it would classify each interaction against them, and there is a full audit trail."

"Those three observe activity. Which one deals with access?"

"Linx Security. It governs access across human, non-human and agent identities in Claude, with access reviews and least-privilege enforcement in addition to visibility and risk detection."

They agreed on the first step, which was asking their Primary Owner to enable the Compliance API under Organization settings > API, since no other role can do so.